**Design Note: Two Streaming Paths in a C# Service Built on the Claude API**

*Context.* A .NET service calls the Claude API through the C# SDK in two places. A nightly job stores finished replies, and a console tool shows text while it is being generated. Both stream, meaning that the reply arrives as a sequence of events.

*Decision 1: no custom message builder.* The SDK itself constructs the final `Message`, including content, tool inputs, stop reason and usage. The service therefore contains no code that stitches deltas (the incremental pieces of a stream) into a result.

*Decision 2: the nightly job aggregates.* It has no use for individual events, so one expression is enough:

```csharp
Message message = await client.Messages.CreateStreaming(parameters).Aggregate();
```

*Decision 3: the console tool collects while reading.* It needs the events and the finished `Message`, so it attaches an aggregator to the loop and asks for the result afterwards:

```csharp
var aggregator = new MessageContentAggregator();
await foreach (RawMessageStreamEvent streamEvent in client.Messages.CreateStreaming(parameters).CollectAsync(aggregator))
{
    // handle streamEvent
}
Message message = aggregator.Message();
```

*Rejected alternative.* One proposal looped over the stream for display and then called `.Aggregate()` on it to obtain the result. Every pass over a stream sends a new request, so that design would call the API twice, and the stored `Message` would come from a different request than the text shown on screen. Each stream in the service uses exactly one of the two approaches.

*Future work.* If a call site moves to `client.Beta.Messages`, its aggregator changes with it. Beta streams are collected with `BetaMessageContentAggregator`, and `MessageContentAggregator` remains the type for `client.Messages`.